**One product line in, one product line out**

An accounting software vendor sells a forecasting add-on and a free receipt-naming utility. It wants the add-on's Claude traffic to keep safety data in its own cloud account, while the utility continues as before. Today both run through a single workspace.

Enterprise Frontier Safeguards (EFS), a beta Zero Data Retention offering for eligible organizations, covers a Claude Platform workspace in full, so partial coverage means dividing the traffic. The vendor uses two workspaces and configures only one for EFS, with its own bucket.

Routing depends on what each request sends: the Developer API key or the workspace ID selects the workspace. The add-on therefore sends the key or ID of the EFS workspace, and the utility sends those of the other one. EFS isn't HIPAA-eligible, and its workspace must not receive protected health information (PHI).